Numbers refuse to line up in a usage reconciler built for a manufacturing group. Its client log shows 40 attempts to read security settings and 31 successful responses, while the activity records show 36 entries.

The reconciler calls the Compliance API Security posture endpoint, `GET /v1/compliance/organizations/{organization_id}/security_posture`. For a parent-organization key, or a single-organization key on Claude Enterprise, the endpoint records a `compliance_api_accessed` activity when the request passes the key, scope and version checks and has no query parameter. It does so whether the request then succeeds or fails.

The activity count therefore need not match either total. A request with no `anthropic-version` header, a key lacking both `read:compliance_org_data` and `read:org_audit`, or an added query parameter misses the condition. A request that clears those checks and fails afterward is still recorded. The reconciler should count attempts that met the condition.